**What should the body of an error response from a FHIR API look like?**

It should be an OperationOutcome resource. The fhir-developer skill in Anthropic's Claude for Healthcare plugin says to use OperationOutcome for all error responses. The resource carries `"resourceType": "OperationOutcome"` and an `issue` array, and each entry in that array has three fields: `severity`, `code` and `diagnostics`. The skill's quick reference shows a missing patient reported with severity `error` and code `not-found`:

```json
{
  "resourceType": "OperationOutcome",
  "issue": [{"severity": "error", "code": "not-found", "diagnostics": "Patient/123 not found"}]
}
```

The skill's validation examples follow the same shape, using code `required` for a missing `Observation.status` and code `value` for an invalid one.